A board-game publisher's PHP tool uses Claude to answer rules questions in a friendly tone. For one translator's review, the team wants a terse, literal system prompt, and everyone else should keep the usual one.

In Claude Managed Agents, the agent object is where `model`, `system` and `tools` are set, through `$client->beta->agents->create` in the Anthropic PHP SDK. A session, meaning one run of that agent, normally takes those settings from the agent it references.

The exception is the `agent_with_overrides` form of the session's `agent` parameter. With it, the translator's session can replace the model, the system prompt or the tools, and the replacement lasts for that session only. Later sessions use the agent's own settings. An existing agent is still required. The exact PHP shape of the override should be confirmed in the PHP SDK repository or the Managed Agents documentation rather than guessed.